**A credential in our Claude Tag audit trail seems to continue under a different ID. How do I connect the old one to the new?**

Check for a `ccr_agent_proxy_credential_rotated` event in the Activity Feed. It's recorded when a Bundle credential's secret is replaced outside the Claude Tag API, and it holds both IDs. The `id` from before the change is in `previous_credential_id`, and the `id` after it is in `credential_id`. Search for your old value in `previous_credential_id`, then carry on with the `credential_id` from that event. The Claude Tag API itself is a beta for Claude Enterprise organizations only.